**`scheduledTasksEnabled` set to `false` in Claude Desktop**

`scheduledTasksEnabled` is a Claude Desktop managed configuration key whose `false` value behaved differently from v18.19841.1 (2026-12-01). With the key at `false`, the Scheduled page in Cowork and the Routines page in Code stayed available while a person had tasks saved on the computer. Each page lists those saved tasks with a Delete button as the only control. The tasks still do not run.